# How to move a webhook handler off the deprecated `data.id`

Handlers for Claude Managed Agents webhooks that look up resources with `data.id` depend on a deprecated field. Its replacement is the ID field named for the resource, and the change takes three steps with the Anthropic Python SDK.

**1. Find the generic lookups.** Search for reads of `id` on the `data` object, such as this line:

```python
session = client.beta.sessions.retrieve(event.data.id)
```

Leave `event.id` alone. That is the top-level event ID, which is a different field.

**2. Confirm what the payload offers.** A session event's `data` object lists the event kind in `type`, then `session_id`, `organization_id` and `workspace_id`, alongside the deprecated `id`. The session's identifier is therefore already present under its own name.

**3. Pick the ID inside each branch.** The recommended flow is to switch on `data.type`, fetch the resource by its named ID, and acknowledge. Each branch knows which resource it deals with, so it knows which field to read:

```python
data = event.data
match data.type:
    case "session.status_idled":
        session = client.beta.sessions.retrieve(data.session_id)
        notify_user(session)
    case "vault_credential.refresh_failed":
        alert_oncall(data.vault_credential_id)

return "", 204
```

Here `event` is the result of `client.beta.webhooks.unwrap()`, which verifies the delivery's signature, and `notify_user` and `alert_oncall` are application functions in a Flask route.

The final line needs no edit during this migration. It returns 204 with an empty body, and that counts as an acknowledgement because every status in the 2xx range does. A route that answers 200 today acknowledges deliveries just as well.